**Charging a customer from your operator service account**

To have a linked customer pay while your app authenticates as its operator service account, set `bill_to: "user_profile"` in `billing_policy` and attach two headers. One opts the request into the linked billing beta on the Claude API, and the other says which customer pays. Forget the opt-in and you get a `400 invalid_request_error` that has no error code. Forget the customer's ID and you get a 400 with the code `user_profile_required`. The opt-in is the beta header `user-profiles-billing-2026-10-01`, and the customer's user profile ID goes in `anthropic-user-profile-id`.